**Q: Linear webhook CRUD over GraphQL: which fields?**

The Linear API reference in the `linear-api` skill of Anthropic's claude-tag-plugins repository gives five. For reading, `webhooks(first)` lists webhooks and `webhook(id)` gets a single one. For creating, use `webhookCreate` with this input:

```
webhookCreate(input: {url, teamId, allPublicTeams, resourceTypes, secret, enabled, label})
```

For changes, `webhookUpdate(id, input)` modifies an existing webhook and `webhookDelete(id)` removes one. Two of the creation fields matter beyond setup: `resourceTypes` takes values such as `Issue` or `Comment`, and `secret` is the value used to compute the `Linear-Signature` header that you check on each delivery. Note too that `teamId` must be the team's UUID, not its key.